# `process_query` in the Rust MCP client

`process_query` is the core method of the Rust chatbot client in the Model Context Protocol (MCP) "Build an MCP client" tutorial, docs version 2026-07-28. It sends the user's query to Claude together with the tools that the connected MCP server offers, then enters a loop. On every pass it reads Claude's reply, saving the `text` blocks and gathering the `tool_use` blocks, which are Claude's requests to run a tool. As soon as a reply holds no `tool_use` block, the method returns the saved text as the answer.

```rust
if tool_uses.is_empty() {
    return Ok(final_text.join("\n"));
}
```